A client that blocks until the agent answers a mid-run question could wait a long time, or indefinitely. The answer may arrive while scripts still run, after the agent gets to the message later, or only once a script produces output. It may also never show up as an `agent.message` event, which can happen if the agent begins a script or a wait in that response. This applies to a `user.message` sent during open scripts in Claude Managed Agents with async tools (beta).